A backend engineer is reviewing a small server before his team adopts it. He wants to know how much logic it adds on top of Anthropic's API, and whether the local and hosted versions could behave differently.

The server is the TypeScript MCP server for Claude Managed Agents, found at `managed-agents/mcp-server-typescript` in anthropics/claude-quickstarts. It exposes nine tools. Eight of them map 1:1 to Managed Agents endpoints. The ninth, `wait_for_idle`, is a shim: it turns the SSE (server-sent events) stream of a session into an ordinary request and response.

The same handlers serve both transports, stdio and HTTP. The nine tool registrations sit in `src/tools.ts` and the Anthropic SDK calls in `src/managed-agents.ts`, and both files are shared. The entrypoints are separate: `src/server.ts` for stdio and `src/server-http.ts` for HTTP.